**Q: Isn't it true that once a Claude Managed Agents agent calls my custom tool, I must return the result before sending anything else?**

With async tools (beta) turned on for the session, you can message the agent while the tool runs. A client does three things, shown here with the Python SDK:

1. Start the tool in the background when `agent.custom_tool_use` arrives.
2. Send a `user.message` in the meantime.
3. Send `user.custom_tool_result` once the result is ready.

```python
case "agent.custom_tool_use" if event.name == "deploy":
    threading.Thread(target=deploy, args=(event.id, event.input)).start()
    client.beta.sessions.events.send(
        session_id,
        events=[{"type": "user.message", "content": [
            {"type": "text", "text": "While that runs, draft the release note."}]}],
    )
```

Your `deploy(call_id, tool_input)` function does the work and finishes with:

```python
client.beta.sessions.events.send(
    session_id,
    events=[{
        "type": "user.custom_tool_result",
        "custom_tool_use_id": call_id,
        "content": [{"type": "text", "text": text}],
        "is_error": is_error,
    }],
)
```

This code skips permission outcomes, so use it only with tools on `always_allow`.